**Q: My Agent SDK host asked Claude Code to change models and got back `Model switch blocked by a PreModelSwitch hook`. When I type `/model` myself, the message includes a model name. Are these two different errors?**

They report the same condition. A PreModelSwitch hook, which gets to approve or refuse a requested model switch in Claude Code, didn't approve this one, so the session stays on its current model. For a command you typed, the message names the target:

```text
Model switch to Opus 4.6 was blocked by a PreModelSwitch hook: Opus 4.6 is retired for this project. Use a newer model.
```

When the request comes from an Agent SDK host or from Remote Control, the target model is left out. The reason after the colon tells you what refused the switch.